A solutions architect for an airline's support team is managing two kinds of routing setup, one on the customer side and one on the staff side. She asks whether a single permission family handles both in Zoom Contact Center.

According to the Zoom plugin's granular OAuth scopes reference, there are two families of scopes, the permissions an app requests. Consumer routing profiles use the resource `consumer_routing_profile`, and agent routing profiles use `agent_routing_profile`. Each has `read`, `write`, `update` and `delete` variants ending in `:admin`, such as `contact_center:update:consumer_routing_profile:admin`.

Getting one profile and listing them all share the same read scope, so no `list_` scope appears in this group. Get an agent routing profile and List agent routing profiles both use `contact_center:read:agent_routing_profile:admin`. The Zoom plugin is a partner-built plugin for Claude.